**When do risk checks run, and can I use local time?**

*Our team isn't on UTC. What's the schedule for risk detection in self-hosted Claude Managed Agents?*

The first check begins as soon as an administrator turns risk detection on. After that, a check runs every day at 6:00 AM UTC by default. Only one check runs at a time.

For another zone, set `console.timezone` (environment variable `CMA_CONSOLE__TIMEZONE`) to an IANA time zone name. Its default is `UTC`. The value governs two things: the time zone of the daily check and the times shown in emails.

Put the key in the server's settings file, adding it to the `console` section if one exists, then apply the change. Docker Compose and Kubernetes deployments need it in the file, not as a variable.